The director of an animal rescue wants Claude to understand how her team's files and records are spread around. She assumes she must first write a long inventory of every system, so she keeps putting it off.

In the Claude Academy tutorial "Claude for nonprofits in action: getting started," the information is gathered through conversation. An operations lead asks Claude to learn where her organization keeps everything, and Claude responds by asking her a few quick rounds of questions. The operations lead's part at this stage is to answer them. The director can follow that example: make the request in Claude, then reply as the questions arrive. The questions are the first step of the tutorial's setup. After them, the operations lead connects the one tool that Claude can't reach yet, and Claude saves the resulting map of where things live to memory.